**Q: I'm a designer and a bit skeptical. Did a content designer at Brex really build a Figma plugin with Claude Code?**

He did. Andy Reed, Senior Content Designer at Brex, used Claude Code, Anthropic's agentic coding solution, to build a Figma plugin that automatically reviews designs against Brex's standards. According to Anthropic's October 2025 article on Brex, Reed never imagined he would be writing code and building Figma plugins when he joined the company as a content designer. Describing what working with Claude Code is like, he said: "It feels like I have the world's best intern."